# How to Launch a Zoom Contact Center Channel in Campaign Mode

Campaign Mode is a pattern for Zoom Contact Center in which an integration fetches campaigns and chooses the channel to launch from them. The partner-built Zoom plugin for Claude describes it in five steps in its Contact Center architecture and lifecycle document.

1. **Fetch the campaigns.** Use the campaign API key for this step.
2. **Choose a channel.** Pick it from `translatedCampaignChannels`.
3. **Create the channel item.** Set `useCampaignMode=true` when creating it.
4. **Launch the service UI.**
5. **Release conflicts on a switch.** When switching channels, release any conflicting channel services.

## The channels involved

The plugin's architecture groups channels in what it calls the Channel Service Layer. That layer has four members: Chat, Video, ZVA, and Scheduled Callback.

## Keeping the general lifecycle in view

The same document gives a canonical lifecycle for Contact Center integrations, and it is worth checking a Campaign Mode build against it. An integration first initializes context and then determines the active engagement context. Next it builds or initializes the channel service or client and registers callbacks before launching the UI. After that it starts the channel view, processes status and context events, and finally ends and cleans up, for seven steps in total.

The rule to carry over is the order of callbacks and UI. The five Campaign Mode steps do not list callback registration, but the canonical lifecycle places it ahead of the UI launch, so have the callbacks registered before reaching step 4 above.